**Q: What fraction of the normal input price does a Claude prompt cache hit cost?**

That depends on the model, so no single figure applies. Cache hits and refreshes, where a request reuses an already cached prompt prefix, fall into three tiers relative to the base input price:

- **0.025x:** Claude Fable 5.2, Claude Mythos 5.2, Claude Fable 5.1 and Claude Mythos 5.1.
- **0.05x:** Claude Opus 5.6, Claude Opus 5.5, Claude Sonnet 5.6 and Claude Sonnet 5.5.
- **0.1x:** all other models, which use this standard multiplier.

Check the exact version, since neighbors differ. Claude Sonnet 5.5 and Claude Sonnet 5 both have a $2/MTok base input price, yet a cache hit costs $0.10/MTok on Sonnet 5.5 and $0.20/MTok on Sonnet 5.